**We're retiring an internal reporting skill that our Claude agents no longer use. What request removes the skill itself rather than one of its versions?**

That is Delete Skill in the Claude Platform Skills API. Send `DELETE` to the skill's own path:

```
DELETE /v1/skills/{id}
```

Replace `{id}` with the skill's ID, so a skill identified as `skill_abc123` is removed with `DELETE /v1/skills/skill_abc123`. The API has two delete operations, and the path tells them apart. A path that stops at the ID targets the skill. A path that continues with `/versions/{version}` is Delete Version, which targets a single version of it. To look at the skill first and confirm you have the right ID, call Get Skill with `GET /v1/skills/{id}`.